**Q: I run developer tooling for our company. I assumed each engineer has to set up Claude Code's auto mode trust list in their own settings file. Is there a central way?**

Yes. Managed settings let you deploy the `autoMode` configuration across your organization. The `autoMode` settings block tells auto mode's classifier which repos, buckets and domains your organization trusts, so it stops blocking routine internal operations.

This matters because, by default, the classifier trusts only the working directory and the current repo's configured remotes. Actions like pushing to your company's source-control org or writing to a team cloud bucket are blocked until they're added to `autoMode.environment`. Distributing the configuration through managed settings puts it in place across the organization.